**Q: I build my numbers in Excel and then present them in PowerPoint. With Claude, I assume that means two separate sessions and explaining everything twice?**

No, that assumption doesn't match what Anthropic describes. According to the Claude Cowork product guide, Claude can work across Excel, PowerPoint and Word, and it carries context from one application to the other. The guide's own illustration is your case: an analysis and the deck that presents it happen in a single session. The context from the spreadsheet work travels with Claude into the slide work, and Word is the third application covered by the same claim.